Dolores runs a small pottery studio and already uses Claude to draft her class descriptions. She wants a real website where students can sign in and where their details are saved, and she wonders whether she can get there without leaving the conversation with Claude.

The Claude marketplace lists a plugin for this, Macaly Cloud. Its one-line description reads: "Build and publish websites and web apps, store data, and add user accounts directly from Claude." Those three abilities match her needs. Building and publishing gives her the site, data storage keeps the student records, and user accounts provide the sign-in. To begin, she opens the plugin's page at https://claude.com/marketplace/plugins/macaly-cloud and chooses "Add to Claude." From then on she describes the studio site to Claude in her own words.